**Terminal width needed for an unrequested pane**

In a terminal 120 columns wide, Claude Code places a mod's automatically opened pane only if the user has already opened it once, because 110 columns is enough in that case. Before that first opening by the user, the terminal needs 144 columns or more. The two widths are the placement thresholds in Claude Code mods for a pane opened without the user asking.